The head baker expects a dough plan at 3 a.m., produced by an agent on a timer. It hasn't shown up, and the developer who checks the job's history finds nothing marked as an error.

The timer is a scheduled deployment in self-hosted Claude Managed Agents. When one stops starting sessions and its runs show no error, two causes are worth checking.

The first is server availability. Servers that were busy or down cause late and skipped runs, so the developer should find out whether the bakery's servers were up and responsive around the scheduled time.

The second is authorization. Schedules don't run on a server that uses your own authorization service. If the bakery's server is set up that way, the scheduled deployment won't start sessions there, however healthy the agent and its environment are.